A patient advocate worries that faster drug development might mean weaker safety, and she looks for a physician's view. Anthropic's case study on Bluenote, which builds life sciences agents with Claude, quotes Dr. Eliezer Katz, Chief Medical Officer of Eledon Pharmaceuticals. Katz said his 20+ years as a transplant surgeon taught him that time is the most precious resource for patients waiting for better therapies. He said he is excited to see reliable and intelligent AI agents redefine drug development timelines. On the advocate's concern, his words were: "Across critical functions like Clinical Operations, CMC, and Safety, we can streamline operational complexity—all while preserving the quality standards that ensure patient safety." In his view, shorter timelines give patients back days of quality life.